`artifact_listed_by_default_enabled` and `artifact_listed_by_default_since` are related update types in `ClaudeOrganizationSettingsUpdated` activities from the Claude Compliance API (`GET /v1/compliance/activities`). `artifact_listed_by_default_enabled` is a boolean and records a change to the setting that lists artifacts shared across the organization by default. `artifact_listed_by_default_since` records a change to the time from which those shared artifacts are listed by default.